**Which credential a 401 `authentication_error` points to**

`authentication_error` (HTTP 401) reports an issue with the credential on a request to Claude, and the credential in question varies by platform:

- **API key:** it may be malformed, revoked or expired.
- **Claude Platform on AWS:** the AWS credentials or the SigV4 signature on the request can also be the cause.
- **Claude Models on Google Cloud (Anthropic managed):** the Google Cloud credentials can be at fault.